**Q: If I put third-party tokens in a Claude Managed Agents vault, the API never hands those secrets back, correct?**

Correct. All secret values in a vault are write-only and never returned.

A vault lets you register third-party credentials once and reference them through `vault_ids` when you create a session, with Anthropic handling OAuth refresh. You create one with a `display_name` and optional `metadata`, and its ID is prefixed `vlt_…`.

Keep the scope in mind: vaults are workspace-scoped, so anyone with a workspace key can reference them. Revoke access by deleting or archiving.